The Microsoft 365 connector links Claude to a user's Microsoft account. With it, Claude can search, analyze, and act on Outlook email, the Outlook calendar, and files in OneDrive. A work or school account adds two more services, SharePoint and Teams. The user asks Claude for what is needed, and Claude pulls the right information or takes the action. For a work or school account, taking actions depends on an admin enabling write tools.